**What to install to run per-document agents on Claude in LlamaIndex**

Running a LlamaIndex pipeline in which Claude answers questions and a Hugging Face model produces the embeddings takes the framework plus two integration packages. In the Claude Cookbook's multi-document agents notebook, a Python recipe from March 2, 2024, the framework is `llama-index`, the Claude connection is `llama-index-llms-anthropic`, and the embedding connection is `llama-index-embeddings-huggingface`. Each one has its own notebook command: `%pip install llama-index`, then `%pip install llama-index-llms-anthropic`, then `%pip install llama-index-embeddings-huggingface`.